# Four easy mistakes in Python scripts for Claude project tags

These mistakes turn up in scripts that call the beta project tag endpoints of the Claude Admin API (beta header `ce-project-tags-2026-10-09`, paths under `https://api.anthropic.com/v1/organizations/apps`). A tag key is a named category, and a project tag assigns a project a value for it.

**Tidying up a project ID.**

```python
# Wrong: alters the ID
path = f"/projects/{project_id.lower()}/tags"
# Right: sends it unchanged
path = f"/projects/{project_id}/tags"
```

A project ID is an opaque string. The script shouldn't reformat it or read meaning into it.

**Going straight to the updates.** A run should open with List Project Tag Keys, `GET /project_tag_keys`. If the response is a `404` error, the script stops there instead of working through its projects.

**Trusting what looks the same on screen.**

```python
"caf\u00e9 team" == "cafe\u0301 team"   # False
"Region" == "region"                    # False
```

The API makes these distinctions too. A name in `tags` has to equal a tag key's `key` exactly, with the same case, and values are compared just as strictly. Identical text in two Unicode forms counts as two values.

**Pasting in characters that nobody can see.** A value can't contain tabs, line breaks, other control characters or invisible characters. A spreadsheet cell with a line break in it breaks this rule, and so does text that carries a zero-width space:

```python
value = "Platform\u200bTeam"   # contains a zero-width space, not allowed
```

Combined emoji that are built with joiners fail for the same reason, since the joiners inside them are invisible characters.